**New to this: I see setting names like `server.addr` for self-hosted Claude Managed Agents. How do I write that in YAML, and how do I work out the env var name?**

Read each dot as one level of nesting in the settings file. The key `server.addr` means the `addr` key inside the `server` section:

```yaml
server:
  addr: 0.0.0.0:8400
```

For the variable, start with `CMA_`, write the key in capitals, and replace every dot with two underscores. That turns `server.addr` into `CMA_SERVER__ADDR`.

Underscores already in the key stay single, so `server.max_connections` becomes `CMA_SERVER__MAX_CONNECTIONS`. Settings labeled "file only" are the exception, since they have no variable at all.